**Q: The grader came back with `failed` on my outcome, so that run is junk. Does Claude Managed Agents discard the transcript for me?**

It doesn't. A `failed` result, returned when the rubric does not apply to the deliverables, moves the session to `idle`, and the transcript stays stored. Sessions in Managed Agents (beta) are stateful resources, and their transcripts persist until you delete them. That holds whether the outcome ended as `failed` or `satisfied`, and it holds for sessions that never had an outcome at all. If you want the record of that run gone, the deletion is your step to take. Keeping it has a use too: the session retains the history of the prior outcome, and you can continue it as a conversation or start a new outcome.